**A chat window that already printed part of the answer**

Suppose a chat interface printed "An ind" before a Claude API stream paused, and the resumed stream sends those characters again. Printing them a second time would duplicate the text. The Resumable Messages beta labels each delta so the interface can tell output that the paused response returned (`true`) from fresh output (`false`). The skip applies only when the interface really showed that output earlier. The label is the `replayed` field of `content_block_delta`.